Every question sent to a board-game rules assistant carries the same rulebook, the same instructions and the same tool definitions, followed by one player's short query. The developer wants to know the most she could save by not paying full price for that repeated text.

Prompt caching on the Claude API fits, and its savings ceiling (the upper bound on what it can save) can be sized before any code changes. She first isolates the spend on input that is shared and byte-stable across requests, meaning identical down to the byte. That input is the would-be cached prefix. She then reprices it at the cache-read rate of the Claude model her app uses, and the gap is the ceiling. That rate is a fraction of the base input price and differs by model, so she looks it up on Anthropic's Pricing page instead of reusing another model's figure.